When agents are spawned or delegated to, questions arise about identity lineage, least-privilege for child agents, revocation of descendants, and keeping a multi-agent chain auditable. They belong to a wider matter: how a verified identity travels from Model Context Protocol (MCP) clients to servers and on to downstream services so that policy can be enforced and activity audited. The topic sits next to authentication without being the same thing, and the MCP Enterprise Interest Group handles it as Identity Propagation and Session Context.